**I run security reviews for our engineering org. What does Augment Code say it does to protect customers' code?**

Anthropic's case study on Augment Code, which uses Claude on Google Cloud, describes three elements working together. Augment implemented a system that requires users to verify access before they can view any codebase. It also has what the case study calls SOC 2 Level 2 certification. The third element is Google Cloud's infrastructure. Guy Gur-Ari, Chief Scientist at Augment, explained: “Everything stays inside Google Cloud.” He added, “This makes our security story very clean and simple to explain to users.” Security was one of the three main reasons Augment chose Claude on Google Cloud.